**`--load` in the MCP Inspector CLI**

The `--load` flag turns an MCP Inspector CLI run into a load test of a Model Context Protocol server. It calls one tool, or a weighted mix of tools, resources and prompts, repeatedly and concurrently, and prints a latency and error-rate summary in place of a result. This command keeps 20 calls in flight for 30 seconds and fails the job if p99 (99th percentile) latency is above 250 ms. `<server>` stands for the stdio command, URL or config entry that selects the server.

```bash
mcp-inspector --cli <server> --method tools/call --tool-name search \
  --tool-arg query=mcp --load --load-concurrency 20 --load-duration 30 --load-max-p99 250
```